**Sample request body for a hybrid caching setup?**

*Support bot on the Claude Messages API. The instructions are fixed and the dialogue keeps growing. I learn best from JSON.*

Give the system prompt an explicit cache breakpoint, and let automatic caching cover the conversation:

```json
{
  "model": "claude-opus-5-6",
  "max_tokens": 1024,
  "cache_control": { "type": "ephemeral" },
  "system": [
    {
      "type": "text",
      "text": "You are a helpful assistant.",
      "cache_control": { "type": "ephemeral" }
    }
  ],
  "messages": [{ "role": "user", "content": "What are the key terms?" }]
}
```

The outer `cache_control` is the automatic part: the system applies it to the last cacheable block and moves it forward as messages accumulate. The inner one marks the system text block. Together they use 2 of the 4 breakpoint slots. Amazon Bedrock (`bedrock-runtime`) rejects the outer field with a 400 error.